**A loop that belongs in code**

Fantasy football managers ask an assistant which of their players scored above their season average last week. The app has one tool that fetches a single player's stats. The task is plainly a loop: fetch each player, compare two numbers, keep the matches. The developer is about to write a special-purpose "fetch and compare" tool for it, and another for every similar question.

Programmatic Tool Calling (PTC) on Claude Platform is built around this pattern. PTC runs a script and invokes tools from code, so the existing stats tool can be called inside the loop and the comparison can happen in the script.

Adoption means doing the PTC setup and understanding the script execution model. PTC pays in some cases, so the developer checks whether his workload is one of them before converting every question.